When an account executive (AE) at Anthropic wants to see usage trends for a top account, the business development team can prompt Claude for a dashboard. Data analysis of this kind also serves outbound work: accounts showing usage but lacking a sales opportunity are often worth contacting, John Albert wrote on August 7, 2026. He finds them by running a prompt over an AE's entire book, a favorite workflow of his that he calls an "undiscovered usage" prompt.